`claudeCode.transcriptWidth` is a setting for Claude Code in VS Code that was extended twice in version 2.1.349, released December 16, 2026. It gained a `full` option, which let the chat fill the panel in the new look. The plan tab also began to follow the setting in the new look, so plans could be wider than before.